Kenji builds indie games and uses Claude Code through his Claude Max account. He is happy for his debugging sessions to help improve the assistant, but his login address contains his full name. He has been thinking about opening a second account under a throwaway address so the sessions aren't tied to it.

Anthropic already separates the two. On consumer plans such as Claude Free, Pro and Max, including Claude Code used from those accounts, a user may allow Anthropic to use chats and coding sessions to improve Claude. Where the user has allowed this, Anthropic automatically de-links that data from the user ID, for example the email address, before Anthropic uses it. Because the step is automatic, Kenji has nothing to request once he has given permission, and he can adjust his privacy settings at any time.